A 403 `permission_error` from Claude Platform on AWS that mentions `sts:GetWebIdentityToken` or `sts:TagGetWebIdentityToken` points to a missing AWS STS permission. The message names the action that was denied, so it shows what to add to the calling principal's policy. This error occurs even when the principal's `aws-external-anthropic` actions are granted. Both STS actions are required, and that is true for callers using SigV4 as well as callers using an API key.